Getting a Zoom Meeting SDK bot on Linux into a meeting waits on successful SDK authentication. In the partner-built Zoom plugin's "Transcription Bot (Linux)" guide for Claude, a `JoinParam` gets `userType = SDK_UT_WITHOUT_LOGIN`, and its `param.withoutloginuserJoin` member receives `meetingNumber`, `userName` and `psw`:

```cpp
auto& params = join_param.param.withoutloginuserJoin;
params.meetingNumber = 1234567890;
params.userName = "Transcription Bot";
params.psw = meeting_password;
```

The bot then calls `meeting_service->Join(join_param)`. All of this sits behind a check for `AUTHRET_SUCCESS` inside the callback `onAuthenticationReturn`.